`client.beta().environments().create(params)` creates an environment for Claude Managed Agents (beta) in Anthropic's Rust SDK, and the response's `id` field is the environment ID. Its argument is an `EnvironmentCreateParams`, which takes the name in `new(...)` and a cloud configuration in `.config(...)`.

```rust
use anthropic::types::beta::environments::{
    BetaCloudConfigParams, BetaLimitedNetworkParams, EnvironmentCreateParams,
};

let network = BetaLimitedNetworkParams::new();
let params = EnvironmentCreateParams::new("my-dev-env")
    .config(BetaCloudConfigParams::new().networking(network));
let environment_id = client.beta().environments().create(params).await?.id;
```

When an environment has to be created in code, do it in setup and store the ID.